Allowing 500 dynamic workflow agents at once is possible on a self-hosted Claude Managed Agents server only with `store.backend: postgres`. The simultaneous-agent limits, `workflows.max_live_threads_per_run` for a run and `workflows.max_live_threads` for a session, reach `2000` there but only `128` with `memory`. The total number of agents that one run can start follows the same pattern: `workflows.max_agents_per_run` tops out at `10000` with `postgres` and `2000` with `memory`. None of the three can be lower than `1`.